The SDK Architecture Pattern is the guide that the video-sdk/windows skill calls its master document. The skill belongs to the partner-built Zoom plugin in the anthropics/knowledge-work-plugins repository, and the guide lives at `concepts/sdk-architecture-pattern.md`. It teaches a universal 3-step pattern for the Zoom Video SDK on Windows. First, get a singleton, which may be the SDK, a helper, the session or the users. Second, implement a delegate, which holds the event callbacks. Third, subscribe and use.